**Q: If I request video from Zoom RTMS, I get the shared screen along with it, right?**

No, screen share is a separate media type. The `zoom-rtms` skill in the partner-built Zoom plugin (GitHub repository anthropics/knowledge-work-plugins) describes the media types of Zoom Realtime Media Streams (RTMS) as a bitmask that you combine with bitwise OR. Audio is 1, Video is 2, Screen Share is 4, Transcript is 8, Chat is 16 and All is 32. The skill marks Screen Share as "Separate from video!", so video plus screen share is `2 | 4`, which equals 6. The skill's own example is audio plus transcript, `1 | 8` = `9`, the value its manual quick start sends as `media_type` in the handshake.